Lower scores on chart reading, a coding gain small enough to be chance, and about 1.4 additional calls for each coding attempt describe one multimodel design that Anthropic tested on Claude Platform. Its price on the coding benchmark came to roughly 2.1 times that of running the model by itself. The design is the advisor strategy, and a developer looking to cut spending would find no savings in these results.